Anyone planning to submit changes to Anthropic's Claude Code skill for building on Claude Managed Agents, or expecting it to receive upkeep, should know that its repository is not maintained and does not accept contributions. It was published as a reference implementation, with Apache 2.0 as its license. These terms apply to the GitHub repository anthropics/launch-your-agent.